Describing one configured rate limit takes two pieces of information: which kind of limiter it is, and what number has been set for it. For organization rate limits, the Claude API pairs these in a single object. The number goes in `value` and the limiter type goes in the string field `type`. That object is called `OrganizationRateLimitValue`.

```
OrganizationRateLimitValue object
  type: string
  value: number
```